**`bedrock:ListFoundationModels` and `bedrock:ListInferenceProfiles`**

`bedrock:ListFoundationModels` and `bedrock:ListInferenceProfiles`, granted on resource `*`, let a self-hosted Claude Managed Agents server read Amazon Bedrock's model lists. The server reads them so that an agent can use a model that came out after the server's release. To skip the lookup, turn it off in the settings file:

```yaml
inference:
  provider: bedrock
  region: us-east-1
  list_models: false
```